Claude Approvals can have an off saved for a repository, for its GitHub organization or for the entire Claude organization, and turning it on at one level does not cancel an off stored at another. Keep that in mind when the Compliance API feed (`GET /v1/compliance/activities`) reports a Claude Code Review repository update. The post-change on/off state applies to one repository, or to every repository of the GitHub organization if `repo_name` equals "*". It is reported as `approvals_enabled` on the `claude_code_review_repository_updated` activity.